**`javascript_exec` and `file_upload`: off unless needed**

`javascript_exec` and `file_upload` are two members of Claude's browser use tool (`browser_toolset_20260801`) that are disabled by default, and the recommended security precaution is to leave them that way unless your task needs them. They share the disabled default with `read_console` and `read_network`. None of these four appears to Claude until you enable it, so a plain toolset entry in `tools` exposes 27 of the 31 declared members. The caution about enabling applies specifically to the first pair.